Write access on a Claude Enterprise connector lets Claude change a connected application, for example by filing a ticket or editing a page. In the common pattern it arrives later than read access. Two things come before it: a workflow has demonstrated that it needs Claude to write, and the risk owner, the person who owns the data risk, has signed off. Until both have happened, the group keeps using the connector read-only.